The startup log of a self-hosted Claude Managed Agents server lists the settings that you set, along with most defaults. Every entry also shows where its value came from. A typical entry looks like this:

```text
server.addr=0.0.0.0:8400 (file)
```

Here `(file)` shows that the address was read from the YAML settings file. Secrets are not printed, and the server writes `***` where a secret value would be.